Mei runs the internal help assistant at a university. She has written two instruction packs, one on course enrolment and one on course changes, and their one-line summaries read almost the same. She asks which part of each pack deserves the most care.

Anthropic's single-agent-loop-kit answers that it is the skill's description. A skill is a body of instructions the main agent loads on demand, and the description is the only part the agent sees before deciding to load it, so it carries the most weight. The kit's fold step gives three rules:

- Say what the skill covers and when to load it, in the words a user would use.
- Keep it to a sentence or two.
- Make it distinct from every other skill's description.

The kit warns that two skills that sound alike will be picked at random, so Mei rewrites her summaries until they clearly differ.